**Async compaction across Claude platforms**

Async compaction (background compaction) builds a summary while the chat proceeds, then swaps it in. Its status is beta, through the Messages API, everywhere it is offered:

- Claude API
- Amazon Bedrock
- Amazon Bedrock (bedrock-runtime)
- Claude Platform on AWS
- Claude Models on Google Cloud (Google managed)
- Microsoft Foundry (hosted on Anthropic)
- Microsoft Foundry (hosted on Azure)

Support for the feature on a platform does not mean support for every model, because the model lists vary by platform.